**Q: I manage our Claude organization. Where is the switch for Claude Motion, and can I give it to only some teams?**

Owners and Primary Owners on Team and Enterprise plans control Claude Motion, the beta feature for short animations, in **Organization settings > Artifacts** (claude.ai/admin-settings/artifacts). That page is where they turn it on or off for the organization. Team plans have it on by default, while Enterprise plans have it off by default. As for restricting access, owners on Enterprise plans can also limit Claude Motion to specific groups by using custom roles, so an Enterprise organization can offer it to only some of its people.